Sales exports from forty taprooms need cleaning every month, and the developer of a brewery chain's reporting tool planned to upload a separate copy of the spreadsheets for each helper agent. With dynamic workflows in Claude Managed Agents (beta), that copying step isn't needed. The agent writes a workflow, a program that runs many agents, and the server creates a session thread for each of those agents as the workflow needs it.

All of a run's threads work in the session's sandbox, so they see the same files. If the session mounts a memory store, its files are shared the same way. Conversation history is not shared: each thread has its own. A helper that cleaned the Portland export and wrote it to disk leaves a file that the others can open, but what it said in its own conversation isn't part of another thread's history.